Effort on Claude Fable 5.1 can take any of the five levels, from `low` through `max`. The upper two, `xhigh` and `max`, are intended for the most capability-sensitive agentic and coding work. The lower two, `medium` and `low`, serve routine or latency-sensitive work, on the condition that your evals have shown quality holds. A Messages API request for such routine work includes:

```json
{
  "model": "claude-fable-5-1",
  "output_config": {"effort": "medium"}
}
```